The deployment pipeline of a used-book marketplace ends with an awkward step. It opens a shell in the SPIRE Server pod and runs `spire-server entry create`, so that the blurb-writing service gets an identity. The maintainer would like to write the identity down as configuration and delete that step.

The identity itself stays necessary: under Workload Identity Federation, each workload calling the Claude API needs a SPIRE registration entry that maps its runtime selectors to a SPIFFE ID, its identity URI. The command is just one way to create it. Clusters that run spire-controller-manager can declare entries with the `ClusterSPIFFEID` custom resource instead of calling `spire-server entry create` directly.

The condition is that controller: the maintainer should confirm that the cluster runs it. The SPIFFE ID is then used in the Anthropic federation rule's `subject_prefix`.